**Review of a firewall change: allowlist for webhooks and file downloads from Anthropic**

The proposed rule set filters incoming connections to a service that receives webhooks from Anthropic and serves files that Anthropic downloads. In summary:

```text
Allowed sources:  160.79.104.0/21
                  34.162.46.92/32
                  34.162.183.95/32
Extra condition:  match on JA4 fingerprint
```

**Comment 1: a range is missing.** Anthropic's webhooks can originate from `160.79.104.0/21` or `153.61.216.0/21`, and file downloads from `160.79.104.0/21` or `153.61.208.0/21`. Either listed range may be the source, and a rule for `160.79.104.0/21` by itself covers neither of the `153.61` ranges. Both sit inside `153.61.208.0/20`, so one entry for the `/20` handles the pair.

**Comment 2: two entries are obsolete.** `34.162.46.92/32` and `34.162.183.95/32` are phased-out outbound addresses that Anthropic has stopped using. Remove them, and check other rule sets for the remaining three retired addresses: `34.162.102.82/32`, `34.162.136.91/32`, and `34.162.142.92/32`.

**Comment 3: drop the fingerprint condition.** JA4, like JA3, is a TLS fingerprint. Anthropic's can change at any time through a software update on its side, so requests from Anthropic shouldn't be identified this way.

**Comment 4: what else guards this service?** The change describes the allowlist as the sole control. These outbound ranges are common to all Anthropic customers, so a matching source shows that a request came through Anthropic without revealing the customer who sent it. Add another access control.

Revised sources:

```text
160.79.104.0/21
153.61.208.0/20
```